**Briefing: measurement and staff adoption of AI agents in finance**

*Subject:* guidance from Anthropic's article "Building AI agents for financial services," published October 30, 2025.

*Metrics at the start.* According to the article, the strongest agent initiatives aim first at problems that everyone already agrees need fixing. Clear metrics matter at this point for two reasons: they reveal whether the solution actually works, and they build momentum for adopting agents more widely.

*Bringing staff along.* The article tells organizations to apply the change management processes they already use for new systems. Employees need to understand how agents work, when their recommendations can be trusted, and how to escalate concerns. Leaders are advised to present agents as enhancing human capabilities rather than replacing them.

*A reported case.* Block's internal AI agent is the article's illustration. It reached 4,000 active users out of 10,000 employees. Those users held 15 different job profiles, covering sales, design, product, customer success, and operations. In one month adoption doubled, and user engagement was increasing 40-50% weekly as employees found new ways to use the agent.

*Measurement as use cases grow complex.* The article says performance metrics should then cover business outcomes and workflow integration success alongside technical accuracy. Observability and human-in-the-loop mechanisms, which keep a person involved in review or authorization, become even more critical. The article asks for comprehensive audit trails recording every agent decision and data source used, real-time monitoring that spots edge cases or uncertain scenarios requiring human judgment, and escalation protocols that route complex cases automatically to appropriate specialists according to clear criteria.